**How to enable interleaved extended thinking across Claude platforms**

Interleaving means that Claude thinks between tool calls. Extended thinking, the deprecated mode configured with `budget_tokens`, is stable on the Claude API, Amazon Bedrock (including `bedrock-runtime`), Claude Platform on AWS, Claude Models on Google Cloud (Anthropic managed and Google managed), and Microsoft Foundry. Interleaving in this mode requires the `interleaved-thinking-2025-05-14` beta.

**Step 1: confirm that the model needs the beta.** Claude Opus 4.6 ignores it, because only adaptive thinking interleaves on that model. Claude Sonnet 4.6 interleaves with it, but the use is deprecated, so choose adaptive thinking. Models that return a 400 error for thinking type `"enabled"` gain nothing from it, as their adaptive thinking interleaves with no beta. In the list of thinking types by model, that group is every model except Claude Mythos Preview, Claude Opus 4.6, Claude Sonnet 4.6, Claude Opus 4.5, and Claude Haiku 4.5.

**Step 2: send the beta.** On Amazon Bedrock (`bedrock-runtime`), it goes in the `anthropic_beta` array of the request body. The fragment looks like this:

```json
{
  "anthropic_beta": ["interleaved-thinking-2025-05-14"]
}
```

The Claude API, Amazon Bedrock (`bedrock-mantle`), Claude Platform on AWS, and both Google Cloud offerings take the beta with any model and disregard it wherever it has no effect.

**Step 3: size the budget for the whole turn.** Once thinking interleaves, `budget_tokens` applies to every thinking block in one assistant turn combined. It may therefore exceed `max_tokens`, up to the model's context window. Going beyond the context window returns a 400 error.